**Getting `invalid_metadata` when tagging a work item**

*My JSON parses fine, yet updating a work item's metadata fails with a 400 and `invalid_metadata`. What's it complaining about?*

The Claude API's beta Update Work Item endpoint, `POST /v1/environments/{environment_id}/work/{work_id}`, returns `invalid_metadata` with HTTP status 400 because of what `metadata` contains. The causes are:

- too many keys
- a key that is too long
- a value that is too long
- a reserved key

You don't need to guess which applies, because the error message names each problem. Read it, then drop keys, shorten the offending key or value, or rename the reserved key. To detect this case in code, check whether `error.details.error_code` in the response body equals `invalid_metadata`.